# Letter to a new teammate: what the Claude Console showed us by July 2025

Welcome aboard. You have the Developer role in our Claude Console organization, so here is some history on the pages and defaults you will meet.

You can open the Cost page. Older notes on our wiki say to ask someone else for spending figures, and they date from before June 23, 2025. Until that day the Developer role reached the Usage page and not the Cost page. Anthropic then opened Cost to Developers as well.

The Usage page became more detailed on May 22, 2025. It gained minute-level and hour-level granularity, and it began to show rates of 429 errors, the rate limit errors that the Claude API returns. When our nightly job misbehaves, I look at the minute view first.

Some of our saved Console prompts have a temperature of 0, while anything you create starts at 1. Anthropic raised the default for new prompts from 0 to 1 on February 24, 2025 so that the Console agreed with the API's default temperature, and it did not alter prompts already saved.

One default changed in the Messages API itself. On May 22, 2025, the default for `top_p`, the nucleus sampling parameter, dropped from 0.999 to 0.99 for all models, with the aim of better answer quality and fewer tool errors. One of our old regression jobs reverts that change with this field in its request:

```json
"top_p": 0.999
```

Requests that omitted `top_p` picked up 0.99 from that date.